**Briefing: reading the Duvo plugin's tool names by verb**

Duvo's plugin, found in the Claude marketplace at claude.com/marketplace/plugins/duvo-mcp, is for creating, monitoring and managing Duvo automations from Claude. Its tools are named operations whose identifiers typically open with an action word followed by the object of that action. Sorting the agent, Pulse dashboard, revision and connection tools by verb gives a view that cuts across subject areas.

**create.** This verb covers agents and access setup alike. On the agent side are `createAgent`, `createAgentCaseTrigger` and `createAgentFolder`. For connections, credentials and integrations, the plugin has `createConnection`, `createCredential` and `createCustomIntegration`.

**attach.** Three revision tools share this verb: `attachRevisionIntegrations`, `attachRevisionLogin` and `attachRevisionSecret`. A fourth, `attachPulseDashboardConnection`, belongs with Pulse dashboards, which are among the items that the plugin can pull up from a workspace.

**authorize and check.** These two verbs form a pair on the same object, in `authorizeMcpOAuth` and `checkMcpOAuth`.

**answer.** The other Pulse tool covered here is `answerPulseDashboardQuestion`.

**consume.** The agent tool `consumeAgentSuggestion` is named for an agent suggestion, and it differs from the three agent tools above in not starting with `create`.

Some nouns recur under two verbs. "Connection" appears in both `createConnection` and `attachPulseDashboardConnection`. "Integration" appears in `createCustomIntegration` and, in the plural, in `attachRevisionIntegrations`.